**The `partial_key_hint` field of an `APIKey` object**

`partial_key_hint` is a field on the Claude API's `APIKey` object, the record returned by the Disable API Key endpoint. It contains a partially redacted hint for the API key rather than the whole key. Its value is either a string or `null`, so code that reads it should allow for both. A typical value looks like this:

```json
"partial_key_hint": "sk-ant-api03-R2D...igAA"
```